Enrolling the same contact twice is the risk of repeating a Common Room run, because each repeat starts a new run. For that reason Claude is told not to retry by itself. What it may do is offer a rerun limited to the contacts that failed, under two conditions: the cause of the failure has been fixed, and the seller agrees. The rule belongs to contact-actions, a skill in the partner-built Common Room plugin in Anthropic's knowledge-work-plugins repository.